One way to tell Claude where content belongs in a workbook is to make the prompt mirror the workbook. Each sheet gets a name, and under it come labeled sections with their figures: holdings and portfolio summary on the first sheet, then sector allocation, key risk metrics and rebalancing recommendations on the second. A last line asks for professional formatting with clear sections and headers. The Claude Cookbook's financial Skills notebook uses this structure in its portfolio prompt for the `xlsx` skill, Anthropic's Excel skill.